A portable path to a plugin's own script is written with `${CLAUDE_PLUGIN_ROOT}` in Anthropic's standard Claude Code plugin example:

```bash
bash ${CLAUDE_PLUGIN_ROOT}/hooks/scripts/validate-commit.sh
```

That command is set in `hooks/hooks.json` together with `"type": "command"`, `"matcher": ".*"` and `"timeout": 45`. It forms the `Stop` hook of the made-up `code-quality` plugin, which the plugin-structure skill of the plugin-dev plugin presents in anthropics/claude-plugins-official.